**Is there a hard cap on how much of a file Claude Code reads at once? I want it to take in a big file whole.**

A limit exists, but it isn't fixed. File reads in Claude Code have a default token limit of at least 25,000 tokens, and `CLAUDE_CODE_FILE_READ_MAX_OUTPUT_TOKENS` overrides it, which helps when larger files need reading in full. The number here is only an example:

```bash
export CLAUDE_CODE_FILE_READ_MAX_OUTPUT_TOKENS=60000
claude
```

The limit also has an exception. When Claude makes a read with the `allow_large` parameter, that read may exceed the limit, provided the context window has room for the content.